Refreshing a screen while an answer is still being written, or running other work alongside generation, requires access to partial output from the Claude API. A report viewer, for example, could render the first paragraphs as they come in and carry out separate tasks at the same time, with no need to hold everything until the last token. Enabling streaming makes this possible, because it hands the application Claude's output on arrival.